Priya, a freelance iOS developer, has three prospective clients who want Zoom meetings inside their own iPhone apps. One runs a clinic, one wants a tool for staff who lead calls, and one wants meetings that match its brand. She wonders whether any guidance already covers app shapes like these.

The partner-built Zoom plugin in Anthropic's knowledge-work-plugins GitHub repository covers them. It is a Claude plugin for planning, building, and debugging Zoom integrations, and its Meeting SDK skill has an iOS file of high-level scenarios at `partner-built/zoom-plugin/skills/meeting-sdk/ios/scenarios/high-level-scenarios.md`.

That file describes three iOS app scenarios: a telehealth client app, an internal host app, and a branded custom in-meeting experience. Priya can match the clinic to the first, the staff tool to the second, and the branded request to the third, then read the short list of design points given for each.